An Owner of an Enterprise organization, Rashid, has turned on Chat and Cowork unified. He wants the marketing staff to keep their automated recurring Claude work, while holding engineers back from anything still in preview, and he is searching the settings for two separate switches.

There is only one. On Team and Enterprise plans, a single scheduled tasks toggle at **Organization settings > Capabilities > Remote sessions** must be on for either kind of task. It governs cloud scheduled tasks in Claude Code, which are in research preview, and cloud scheduled tasks in claude.ai chat and Claude Cowork, which are generally available on Enterprise plans with Chat and Cowork unified turned on. An Owner can't use this toggle to allow the generally available kind and block the preview kind, so switching it off would stop marketing's tasks as well.